AWS AI Factories, the dedicated deployments that let enterprises run Claude on premises, divide responsibilities between the customer and AWS. The customer supplies the data center space, the power, and the cooling. AWS builds and operates the deployment and holds it to the same security and operational standards as any AWS Region, according to Anthropic's announcement of Claude via AWS AI Factories.